**Is there a way to get Claude to look at biology preprints directly? I keep pasting abstracts in by hand.**

Yes. The Claude marketplace on claude.com lists a connector under the name "bioRxiv", and its full name is the bioRxiv Connector. It gives Claude access to preprint data from two servers, bioRxiv and medRxiv. A preprint is a research paper posted before peer review. Although the listing's title mentions only bioRxiv, medRxiv is covered as well, and the listing's one-line summary reads "Access bioRxiv and medRxiv preprint data". The marketplace page for the connector carries an "Add to Claude" link for adding it.